**Q: I heard a large share of Juno's users are dealing with several illnesses at the same time, not just one. True?**

That's correct. Half of Juno's users manage more than three conditions at once, according to Anthropic's customer case study on the company. Juno is an AI health assistant for people with chronic illness, and its voice and text agents run on Claude. The figure describes a user base that had passed 100,000 people since the app launched in October. The same case study notes that people with chronic illness often manage several symptoms a day, many of them correlated with environmental factors, and that most won't keep the manual log needed to find what drives a flare-up.